A shrinking credit balance in Claude for Government is flagged on the Analytics page, in the credit panel of the Self-managed tiers view. While the balance is running low the panel carries a Low balance badge, and when nothing is left that badge gives way to one reading Depleted. Credits due to expire in the next 30 days get their own notice there, stating the amount that expires next and its last usable day, given as a UTC date.